Marisol maintains a billing service in one folder of her laptop, next to several unrelated projects. She uses Claude Code in different permission modes depending on the job, and she wants one rule that keeps its file changes from landing in a neighboring folder, whichever mode she has picked.

Claude Code version 2.1.314 added a setting for this, `permissions.blockWritesOutsideWorkingDirectories`. With it, three tools refuse any path outside the working directories: Write, Edit and NotebookEdit. The refusal applies in every permission mode, so Marisol does not have to recheck the rule when she switches modes. The changelog entry names those three tools only. A Write, Edit or NotebookEdit call aimed at her neighboring project's folder is refused, provided that folder is not one of the working directories.